A logistics company has a team building a dispatch assistant, and the team wants to run the agent server on its own machines rather than use a hosted service. One engineer goes looking for a sign-up button and finds none.

What the team wants is self-hosted Claude Managed Agents, and access to it has to be requested. The route is to contact the company's Anthropic account team and ask for it.

A second engineer at the same company may be in a different position. If she already belongs to a Claude Console organization that has been granted access, she needs no new request. She signs in to the Claude Console at https://platform.claude.com and switches to the organization that has access.